`usage.list_cost` on a thread and `usage.list_cost` on its session measure different things in Claude Managed Agents (beta). A thread is one agent's stream within a multiagent session, and its figure does not add up with the other threads' figures to the session total. There are two causes: the session figure additionally includes session running time, and every figure is rounded independently. Treat the session-level value as the authoritative one.